Priya leads sales operations at an agency group whose teams sell very different things, from websites to event staffing. She needs to know how many kinds of document work a single add-on would cover before she recommends it to all of them.

Automations.app's Proposal & eSign Proposals plugin in the Claude marketplace includes six components, listed under "What's included". Three of them write proposals for particular fields: `creative-and-digital-proposals`, `events-and-field-services-proposals` and `marketing-proposals`. The other three handle different parts of the paperwork. `pricing-and-proposal-options` builds quote tables and commercial options, `contracts-and-client-documents` drafts contracts from confirmed terms, and `esign-proposals-and-documents` prepares documents for e-sign. Priya can match her web teams to the creative and digital component and her event teams to the events and field services one.